**Can I find out who signed off on a connector request, and how many people that single decision covered?**

Yes, from two places. For the outcome and the decider, call `GET /v1/organizations/connector_requests`, or `GET /v1/organizations/connector_requests/{directory_connector_id}` for one request. Each entry has a status of `pending`, `approved` or `denied` and shows who decided. These are Connectors API endpoints, in beta for Claude Enterprise organizations, unavailable with HIPAA readiness enabled, and they need the `anthropic-beta: ce-connectors-2026-09-16` header. For the headcount, read the Activity Feed: `resolved_count` on an `admin_connector_request_resolved` activity is the number of waiting members that the decision answered. An owner's approval in claude.ai normally records only `mcp_server_created`, so expect no resolved activity in that case.